# Code review: nightly batch submitter

The pull request adds a job that calls Claude Platform's beta Create a Message Batch endpoint, `POST /v1/messages/batches`, with a curl smoke test and plain Python helpers.

**Approved: the smoke test.** Each `requests` entry joins a `custom_id` to Messages API `params`, as it should.

```bash
curl https://api.anthropic.com/v1/messages/batches \
    -H 'Content-Type: application/json' \
    -H 'anthropic-version: 2026-10-21' \
    -H "Authorization: Bearer $ANTHROPIC_API_KEY" \
    -d '{"requests": [{"custom_id": "my-custom-id-1", "params": {"max_tokens": 1024, "messages": [{"content": "Hello, world", "role": "user"}], "model": "claude-opus-5-5"}}]}'
```

**Changes requested: the Python helpers.** Here `batch` is the returned `BetaMessageBatch` object parsed into a dict.

```python
params["output_format"] = REPLY_FORMAT                    # (1)
assert len(batch["id"]) == 33                             # (2)
done = batch["request_counts"]["succeeded"] / total       # (3)
```

1. `output_format` supplies the schema for Claude's output format in structured outputs, but it is deprecated and will be removed in a future release. Please set `output_config.format` instead, which replaces it.

2. The batch `id` is a unique identifier whose format and length may change over time. This assertion could fail on a valid batch. Remove it and keep the value as an unparsed string.

3. The ratio feeds a live progress bar, which `request_counts` cannot support. Requests start out as `processing`, and they shift to another status only after the whole batch finishes processing. The bar would sit at zero and then jump. The counts are useful for a consistency check, since their sum always equals the number of requests submitted:

```python
assert sum(batch["request_counts"].values()) == total
```